**Q: I've been writing code for a long time, and I assume Claude at Palo Alto Networks was really only useful for the new hires. Am I wrong?**

By the case study's account, yes. The Claude Platform case study on Palo Alto Networks lists benefits for experienced developers separately from those for newcomers. For seasoned engineers, Claude on Google Cloud acted as an always-available pair programmer. It assisted with complex debugging and with architectural decisions, and it gave instant feedback on code quality and performance optimization. New developers had their own list of gains, such as onboarding in weeks instead of months, so the case study presents the deployment as serving both groups in different ways.